**How to add context mid-session while an outcome is being evaluated**

Suppose an agent on Claude Managed Agents (beta) is drafting a product manual. Your application defined an outcome, a goal for the agent to work toward, with `user.define_outcome`. Partway through, the product's name changes, and you want the agent to know that from now on.

**1. Send the context as a system event.** A `system.message` event appends privileged system-level context. It takes effect for the turn it accompanies and stays in effect for every later turn, so write it as a standing instruction and not as a one-time remark.

**2. Handle rejection.** Only some models accept this event. If the session's primary model is not one of them, the API refuses it with `model_does_not_support_mid_conversation_system`. Check that the primary model supports it before building the feature around it.

**3. Watch the evaluation begin.** `span.outcome_evaluation_start` tells you that evaluation of the outcome has started.

**4. Show that it is still going.** While evaluation continues, `span.outcome_evaluation_ongoing` arrives as a heartbeat. It suits a "checking the draft" indicator. The verdict comes with a different event.

**5. Decide whether to wait for another round.** `span.outcome_evaluation_end` closes one evaluation cycle, and its result determines what happens next:

| Result | What follows |
| --- | --- |
| `needs_revision` | Another cycle |
| `satisfied` | Terminal |
| `max_iterations_reached` | Terminal |
| `failed` | Terminal |
| `interrupted` | Terminal |

Keep listening after `needs_revision`. For the other four, stop waiting for further cycles and record which result arrived, since all four are terminal but only one of them is `satisfied`.